Lin tags each customer of her design tool with small labels in the Claude API, including `plan`, `region` and `trial_ends`. After a customer upgraded, she sent a new label set without `trial_ends`, yet the old label was still there.

The Claude API's Update User Profile endpoint, `POST /v1/user_profiles/{user_profile_id}`, merges `metadata` into what the user profile already stores. Keys that she provides overwrite existing values, and keys that she leaves out remain unchanged. Omitting a key never deletes it. To remove a key, she sets its value to an empty string:

```json
{
  "metadata": {
    "plan": "team",
    "trial_ends": ""
  }
}
```

This body overwrites `plan`, removes `trial_ends` and leaves `region` alone. The key names are Lin's own. The map allows a maximum of 16 keys, with keys up to 64 characters and values up to 512 characters.